**Q: Adding a `--model` flag to my Go tool. Which Claude ids should the help text offer?**

List these four current ids for the Claude API:

- `"claude-opus-5-6"` is Claude Opus 5.6. It is the recommended default, so use it when the flag is omitted.
- `"claude-fable-5-2"` is Fable, the choice for anyone who asks for the most powerful model.
- `"claude-sonnet-5-6"` is a cheaper tier from the current generation.
- `"claude-haiku-5-5"` is the other current-generation cheaper tier.

The version numbers differ across the list: Fable ends in `5-2`, Haiku in `5-5`, and Opus and Sonnet in `5-6`, so copy them carefully. The flag's value can go straight into the `Model` field of `anthropic.MessageNewParams`, because the Go SDK's `anthropic.Model` type is an alias for `string`.